**Where the Zoom plugin lists its AI Services / Scribe endpoints**

A developer who needs an authoritative list of the endpoints in Zoom's AI Services / Scribe product area can find one inside the partner-built Zoom plugin for Claude. That inventory is a mirror of the official OpenAPI document that Zoom API Hub publishes for the same area. It is titled "Zoom AI Services API" and sits in the GitHub repository anthropics/knowledge-work-plugins at this location:

```
partner-built/zoom-plugin/skills/rest-api/references/ai-services.md
```